A mobile developer at a fitness company finds that her code-scanning project is sitting idle after a migration. She owns the project and wants it running again, but first she wants to know what that will switch on and whether it costs anything.

In the latest version of Claude Security, a project moved from the retired earlier version can arrive paused. The Claude changelog entry dated November 23, 2026 says the project's owner can click Resume scans. Resuming turns on continuous monitoring, which is charged at token cost. She should also check with teammates whose projects never looked idle: projects that had a schedule on normally start continuous monitoring by themselves, and that is charged at token cost too.